Enterprise Admin Console settings that Claude Code applies in the terminal can be bypassed by a developer who has no administrator access. The bypasses differ in what limits them. Keys in the computer's managed settings, such as `forceLoginOrgUUID`, `allowedProviders` and `requiredMinimumVersion`, limit some. A key in the organization's console JSON, `allowManagedHooksOnly`, limits the bypass through mods. For others, such as routing traffic through a personal proxy and certificate authority or running `claude mcp serve`, only controls outside Claude Code provide a limit.